Per-token price is a misleading way to rank Claude models, because it leaves out what happens when a task fails. A failed task still bills the tokens it used. The retry bills again, and the failure may cost something further downstream. The tasks that the cheaper model fails therefore decide the bill. When choosing or switching models on Claude Platform, price each candidate in cost per completed task, and take that measurement on your own traffic.